**Q: I'm building the image for our Claude Code self-hosted runners. Can I bake in an SSH key and cloud credentials so sessions can clone and push?**

Leave out long-lived SSH keys, cloud-provider credentials and personal access tokens that grant more than a session needs. For credentials used during a session, such as push or API tokens, mint them per session from your wrapper script. The first clone needs separate handling because it happens before the wrapper runs. You have two routes: a `checkout` lifecycle hook, or the `--use-anthropic-git-proxy` flag, which fits only when all of a session's repositories are on github.com. These rules apply to Claude Code self-hosted environments, in public beta on Team and Enterprise plans, where runners execute model-directed code in your network.